**What the basic tool-use infrastructure handles**

The basic tool-use infrastructure built in Python in the Claude Academy course on Claude with Google Cloud's Vertex AI takes care of three jobs automatically once it is in place: message passing, tool result formatting and conversation flow. With those handled, it is easy to build Claude assistants that perform multiple related tasks in sequence, such as calculating a date with one tool and then setting a reminder with another.